**Worked example: printing Claude's thinking and its answer in C#**

A console program asks Claude Opus 5.6 to multiply two numbers and prints both a summary of the reasoning and the result. It uses the Anthropic C# SDK and the types in `Anthropic.Models.Messages`.

```csharp
using System;
using Anthropic;
using Anthropic.Models.Messages;

AnthropicClient client = new();

var response = await client.Messages.Create(new MessageCreateParams
{
    Model = "claude-opus-5-6",
    MaxTokens = 16000,
    Thinking = new ThinkingConfigAdaptive { Display = Display.Summarized },
    Messages = [new UserMessageParam { Content = "Solve: 27 * 453" }],
});

foreach (var block in response.Content)
{
    if (block.TryPickThinking(out ThinkingBlock? t))
    {
        Console.WriteLine($"[thinking] {t.Thinking}");
    }
    else if (block.TryPickText(out TextBlock? text))
    {
        Console.WriteLine(text.Text);
    }
}
```

The request follows the usual shape of model, `MaxTokens` and messages passed to `client.Messages.Create`, with one added line. That line assigns a `ThinkingConfigAdaptive` object straight to `Thinking`. The property's declared type is `ThinkingConfigParam?`, which converts implicitly from each concrete variant class, so nothing has to be wrapped around the object.

`Display = Display.Summarized` is the part that makes the reasoning visible. On Fable 5/5.1/5.2, Mythos 5/5.1/5.2, Opus 4.7+ and Sonnet 5+, display is omitted by default and the thinking text arrives empty. Claude Opus 5.6 belongs to that group, so without the opt-in `t.Thinking` would have nothing to print.

In the loop, each `block` is a `ContentBlock`, a union that can hold different block kinds. The `TryPick*` methods narrow it: `TryPickThinking` yields a `ThinkingBlock` whose text is in `Thinking`, and `TryPickText` yields a `TextBlock` whose text is in `Text`. Thinking blocks sit ahead of the text block in `response.Content`, so the `[thinking]` output is printed before the answer.